Yusuf runs a small analytics product in which Claude calls an outside charting server. His renderer assumes the server's reply is always a plain string, so it prints garbage whenever a chart comes back.

The block he is rendering is `mcp_tool_result`, which appears in beta Messages responses from the Claude API (`POST /v1/messages`) and holds what an MCP tool returned. It has `tool_use_id`, a boolean `is_error` that defaults to false, and `content`, which is either a string or an array of text blocks and image blocks. An image has `type: "image"` and a base64 image `source`. When an image is left out, a `text` block takes its place, so Yusuf cannot count on a picture being present.

```python
content = block["content"]
if isinstance(content, str):
    show_text(content)
else:
    for part in content:
        if part["type"] == "image":
            show_image(part["source"])
        else:
            show_text(part["text"])
```

The two `show_` helpers in this plain Python are his own.